**Q: I added a few products a couple of weeks ago. What will the inventory-planner skill say about when they run out, given there's barely any sales data?**

It will name them as having too little history and give no date. The inventory-planner skill in Anthropic's small-business plugin forbids inventing a velocity (units sold per day), a lead time or a stockout date. Items without enough data are reported by SKU, the item's identifying code, rather than smoothed over. The skill cites new items with two weeks of history as a case to flag as "not enough history," by name, and the buy list has a group for anything with too little history to judge.